`updated_at` on a Claude Duet session is not a dependable sign of new activity, because messages can be added while the timestamp stays the same. A Claude Enterprise export using the Compliance API remote session endpoints, which return these sessions in beta, should pull the transcript again periodically from the messages endpoint. Here `$SESSION_ID` is the session's `id`:

```bash
curl --fail-with-body -sS \
  "https://api.anthropic.com/v1/compliance/apps/sessions/remote/$SESSION_ID/messages" \
  -H "x-api-key: $ANTHROPIC_COMPLIANCE_ACCESS_KEY" \
  -H "anthropic-version: 2026-10-21"
```